**`served_version_id` re-establishes the pin**

`served_version_id`, set through the Claude Enterprise Plugins API, pins an organization-owned plugin through the API however any earlier pin was set, even when it names the version already served:

```
POST /v1/organizations/plugins/{plugin_id}

{"served_version_id": "<version ID>"}
```

Later uploads are stored without being served. The plugin can never be unpinned, so each later build intended for members has to be promoted. During pipeline setup, send this request when the version's `content_scan` is `null` or `completed` with `pass` or `warn`, and deal with any other result beforehand.